**Self-test with answers: rules for measuring Claude API latency on an eval**

The exercises concern a measured latency search, a staged comparison of many speed changes to a Claude API workload. A configuration is a combination of model, effort and thinking, and the baseline is the current setup.

**1. Where do the numbers in the decision rules come from?**
The unchanged baseline runs twice side by side over the same tasks. The gap between the runs, in seconds and in quality, is the noise, and it lets the rules be written with real figures. That run also feeds the prices and the eval check that precedes every search.

**2. The user cares most about one wait but also watches another. Where does a limit on the second go?**
It goes in the first rule, next to the main wait and its percentile, and it must pass the same test as the quality bar.

**3. A latency target exists. What else must be written before comparing?**
The rule must say what meeting the target means. A point estimate under the target in every pass is one possible definition.

**4. A configuration scores just above the quality bar, inside the noise. Is it accepted?**
Not yet. It gets one more pass, as would a score just below. If it remains inside the noise, it is reported as undecided.

**5. The current setup misses the bar. What comes first?**
The search finds a configuration that clears the bar, and that configuration acts as the baseline from then on.